A sales manager once received an AI-made brochure as a single picture. When the price changed, he could not select the text to fix it, and the whole thing had to be redone. He wants design output he can still change afterward. The Moda plugin in the Claude marketplace addresses this problem. According to its listing, Moda "gives Claude a real design canvas for presentations, sales collateral, and marketing assets," and the work it produces is on-brand, with "fully editable text and layers - not flat images or HTML." Layers are the separate pieces that make up a design. Because the text and layers stay editable, by the listing's account, he could correct a price in a Moda design without rebuilding the brochure.